**From a `slch_` ID to a removed channel in Python**

With a channel's `slch_` ID in hand and the Enterprise Admin API key stored in `ANTHROPIC_API_KEY`, a Claude Enterprise organization can permanently take a Slack channel out of Claude Tag:

```python
client = anthropic.Anthropic()
deleted = client.beta.organization.claude_tag.slack_channels.delete("slch_011CZkZmRt4vNq8sHbYw2KdX")
print(deleted.slack_channel_id)
```

There is no way to undo this call, and the Claude Tag API usually refuses it while Claude is on in the channel. The last line prints the ID of the removed channel. The method doing the work is `slack_channels.delete`, found under `client.beta.organization.claude_tag` in this beta API.